`authorization_servers` is the field to change in the MCP server's `/.well-known/oauth-protected-resource` document when publishing split metadata (OAuth metadata edited to send Claude to tunnel hostnames) for an MCP tunnel in Claude Enterprise. Set it to the authorization server's new `issuer` exactly, with any path included:

```json
{
  "resource": "https://docs.abc123.tunnel.anthropic.com/mcp",
  "authorization_servers": ["https://auth.abc123.tunnel.anthropic.com"]
}
```

Here `docs` is the MCP server's route and `auth` is the authorization server's route.